After exporting her Claude data, a data journalist with hundreds of artifacts receives several ZIP files. She selects them all, extracts them into one folder named "backup", and then finds that her artifact list looks much shorter than it should.

In a large Claude data export, the artifact list (the entries that link to each artifact) may be split across several ZIP files. When those parts are extracted into the same place, they may overwrite each other, which can leave only part of the list.

She should extract again and give every ZIP file a folder of its own, for example "part1" for the first file and "part2" for the second. Kept apart this way, each portion of the list stays intact and she can read through all of them.